More than 230,000 people in 60 countries make up the company that Anthropic named as a new partner on October 21, 2026. Those figures, as Anthropic reported them on that date, describe HCLTech, a global technology company that joined the Claude Partner Network as a Global Premier Partner and planned to bring Claude into its client solutions.